# Decision Guide: Which Cost Controls Apply to Your Claude Code Organization?

The tools for watching and limiting Claude Code spend depend on how your organization accesses it. There are three routes: a Claude for Teams or Enterprise plan, the Claude Console (API), or a cloud provider. On the Console and on cloud providers, usage is billed per token to the organization. Where sign-in methods are mixed, each developer is metered according to the method that developer authenticated with.

**If you are on Claude for Teams or Enterprise:**
- See spend in the spend report in org analytics.
- Cap it with spend limits in admin settings.
- Get per-user numbers from the spend report CSV. Enterprise organizations can also use the Enterprise Analytics API.

**If you use the Claude Console:**
- See spend on the Console Cost page.
- Cap it with organization and workspace spend limits.
- Get per-user numbers from the Console dashboard or the Claude Code Analytics API.

**If you use Amazon Bedrock, Google Cloud's Agent Platform or Microsoft Foundry:**
- See spend in your cloud billing console.
- Cap it with your cloud's budget controls.
- Get per-user numbers through OpenTelemetry or an LLM gateway.

**If you need near-real-time, per-user metrics in your own tooling:** choose Claude Code's OpenTelemetry export. It works on all three setups, and no other option streams per-user token and cost metrics into your own observability stack in near real time.

The two analytics APIs belong to different routes. The Enterprise Analytics API goes with the Enterprise plan, and the Claude Code Analytics API goes with the Console.